**Re-uploading the same dataset on every request**

*Each of my follow-up requests to the Claude API code execution tool needs the same cleaned-up CSV. I assumed every call has to start from an empty sandbox. Is that right?*

No. The code execution tool runs code in a container, an isolated sandbox on Anthropic's infrastructure, and that container can be reused across requests. Read `container.id` from a response, then pass it to your subsequent requests. Files written earlier, such as your cleaned CSV, are still there.

Reuse also preserves Python variables when you use programmatic tool calling, the feature in which Claude writes a script that invokes your tools from inside the container. Containers persist for 30 days, so plan reuse within that window.